**Q: My PDF reports are full of charts. I assumed that either the Claude API ignores the images completely or it can cite them like any paragraph. Which is it?**

Neither assumption is correct. With PDF citations in the Claude API, images in the PDF are processed, but only text content can be cited at this time. A citation is the structured reference attached to a text block in the response, and for a PDF it contains quoted text plus 1-indexed page numbers. When you send a report as a base64-encoded `document` block with `"citations": {"enabled": True}`, expect the citations to point to sentences from its text and not to a chart or picture. Don't build an interface that depends on image citations.